A technical writer named Devon talks to Claude Code in the terminal instead of typing, but he would like the space bar left alone and a key combination to start recording.

The Claude Code CLI lets him move the voice dictation key by assigning the `voice:pushToTalk` action to another key in `~/.claude/keybindings.json`. This file makes `meta+k` the trigger:

```json
{
  "bindings": [
    {
      "context": "Chat",
      "bindings": {
        "meta+k": "voice:pushToTalk",
        "space": null
      }
    }
  ]
}
```

Devon wonders whether both keys would record if he dropped the `"space": null` line. They wouldn't. The action takes a single key at a time, and a custom key replaces the default `Space` binding instead of becoming a second trigger. The `null` line just makes the intent visible, and the behavior is identical without it.